Kofi works in security at a logistics firm. He worries that one misleading old chat thread could teach an automated assistant to wake the wrong team at night, and that nobody would catch the error in a stack of drafts.

Anthropic's oncall-kit repository addresses this in its `oncall-setup` skill. At the gate that ends Phase 1 (Mine), where playbooks are drafted from past incidents, Claude must post a standalone checklist as part of the gate's header. It lists every routing-tree handle and every correlation-row action target, meaning anyone who could ever be @-mentioned or paged. Each one goes on its own line for individual confirmation. The skill's reasoning is that these are "the rows a poisoned or mistaken mining pass would weaponize", so they get checked one by one instead of being skimmed inside 40 drafts.